**Preparing a blank server for a podcast agent**

A developer is moving a podcast show-notes agent from his test machine to a newly provisioned server. His startup script installs the Anthropic Python SDK, sets the environment variables, and launches the worker under a dedicated user account. He assumes the folder named in `workdir="/workspace"` will appear on its own.

The script is missing a step. For Claude Managed Agents self-hosted sandboxes (beta), the worker is the process that claims sessions, and its working directory must exist before it starts. On a new host, you create the directory yourself.

Permissions matter as well. The user that the worker runs as needs write access to the directory, so creating it under another account may not be enough.

His script should create `/workspace`, give the dedicated user write access, and then launch the worker. A webhook handler host needs the same preparation before the handler starts.